When an assessment in Claude Code stops because `legacy/$system` cannot be found, the remedy is to run `/code-modernization:modernize $system --source <path to the code>`, with `$system` standing for the system's name. The stop is deliberate: the code-modernization plugin's `modernize-assess` command has no work it can do without the code. Where the path does exist, it is frequently a symlink, and Claude is told to run `readlink legacy/$system` and state where the link points before the assessment starts.